# How to reset Claude Desktop on third-party (3P) on a Mac

Claude Desktop on third-party (3P) stores conversations, settings, and credentials on the device. Before you start, know that the reset is permanent: apart from SSH remote sessions and any export or copy that someone made, the conversation history exists nowhere else, so it can't be recovered once deleted.

Two of the steps come before any deletion.

1. **End plugin server sign-ins.** Sign-ins that the user made to plugin servers outside **Code** are held in the macOS login keychain, and deleting the application-data directory leaves them there. Have the user disconnect each server first. The alternative is to revoke the sign-ins at each server's authorization server.
2. **Clear the operating system entries.** Set `disableDeepLinkRegistration` to `true`, then have each user quit Claude Desktop and open it again. If you skip this, Claude Desktop's entries in the operating system can remain after its folders are deleted or the app is uninstalled.
3. **Delete the main data.** Remove the application-data directory and the `~/Claude/` user-files folder. If the Mac also runs standard Claude Desktop, that mode keeps files in `~/Claude/` as well, and they are deleted with it.
4. **Delete the macOS extras.** Remove `~/Library/Caches/claude-hostloop-plugins/`, where copies of plugins are kept, and the logs in `~/Library/Logs/Claude-3p/`.

These steps don't reach everything. Some data, including Code session transcripts, stays on the Mac until you remove it separately.